**Worked example: a week of requests to Otto Travel**

Otto Travel is a Claude marketplace plugin for planning, booking and managing business travel, and its listing says that it books business flights and hotels right inside Claude. This example follows a traveler through the listing's four suggested prompts, each of which names Otto in a natural-language request.

**Booking a flight.** The traveler types: "Ask Otto to book me SFO to JFK Tuesday morning, aisle seat, under $600". One sentence carries the route, the day and time of day, a seat preference and a price cap. The plugin's flight tools are `search_flights`, `query_flights` and `book_flight`.

**Adding a car.** For a separate trip through Chicago, the request is: "Otto, get me a midsize rental car at O'Hare Tuesday through Thursday". It gives a car size, a location and a date range. Two tools concern rental cars, `search_cars` and `book_car`.

**Staying longer.** A meeting runs over, so the traveler writes: "Otto, extend my Chicago hotel one more night". Extending a hotel stay by a night is one of the changes that the listing says can be made by asking. On the hotel side, the plugin lists `search_hotels`, `get_hotel_rooms` and `book_hotel`.

**Moving the flight home.** The extra night calls for a later departure: "Have Otto move my Thursday flight to Friday". Flights can be rescheduled or rebooked this way. Had the trip fallen through altogether, the traveler could have asked Otto to cancel, which is also done in the conversation.